**Q: Our Claude API app is quick during busy hours, but the first request after lunch always drags. We already use prompt caching. Is there a free fix?**

Prompt caching has three levers for the first request after a quiet spell, and none of them is free: pre-warming the cache, choosing a longer cache duration, and sending keep-alives. All three are billed, so weigh the seconds saved against the added spend.

Your pattern, with idle gaps between bursts, is the shape they suit. A workload with steady traffic gains nothing from them, and neither does one whose cached prefix is short. Check the length of your prefix before paying for any of the three.